Preserved thinking is one reason to keep cleared turn-scoped system messages in `messages`. Such a message has `role: "system"` and `clear_at: "next_user_message"`, and it is cleared (its text no longer reaches the model) once a user message follows. On models with preserved thinking, leaving it in the array means that the conversation before a later thinking block is unchanged, so that block stays valid. Dropping or editing it makes later thinking blocks fail the prefix check, and the request can get a 400 error. This Claude Messages API beta uses the `mid-conversation-system-clear-at-2026-08-21` header.